**`CLAUDE_CODE_SYNTAX_HIGHLIGHT` in Claude Code**

`CLAUDE_CODE_SYNTAX_HIGHLIGHT` is the Claude Code environment variable that switches syntax highlighting off. Give it the value `false`, and highlighting is disabled in three places: diffs, code blocks, and file previews. The reach depends on the installed version. Before Claude Code v2.1.339, the variable covers diffs only, so on those older releases it does not affect code blocks or file previews. Set it in the shell before launch, as shown here for macOS, Linux, or WSL:

```bash
export CLAUDE_CODE_SYNTAX_HIGHLIGHT="false"
claude
```